A colleague has sent Hana, a support analyst on an internal help desk, the identifier of a single local session and asked her to look it up. She has no use for a long list and wants just that one record.

In the Claude Compliance API, one local session is retrieved by placing its identifier at the end of the local sessions path:

```
GET /v1/compliance/apps/sessions/local/{local_session_id}
```

Hana replaces `{local_session_id}` with the identifier her colleague sent and makes a GET request. Two neighbouring paths do different jobs. Leaving the identifier off, as in `GET /v1/compliance/apps/sessions/local`, lists local sessions across the organizations her key may read. Adding `/messages` after the identifier reads that session's transcript. For retrieving the one session itself, the path ending in the identifier is the correct one.